A warehouse-inventory agent written in Go stores its conversation with Claude and converts it to JSON before every Claude API call. The history never changes logically, yet reuse of earlier turns fails unpredictably once the agent starts calling tools.

Prompt caching, which resumes from an already processed prefix, needs that prefix to be 100 percent identical. Some languages, Swift and Go among them, randomize key order during JSON conversion, and this breaks caches. The place to look is the `tool_use` content blocks, which record Claude's tool calls in the history. These two fragments hold the same data with the keys in a different order:

```json
{"sku": "A12", "count": 4}
{"count": 4, "sku": "A12"}
```

The developer should verify that keys in `tool_use` blocks are serialized in a stable order on every request.